An interactive-fiction studio wrote its own loop: when Claude refuses a scene, the code copies the request, swaps the model name and sends it again. The copy still carries `speed: "fast"` from the original, and the developer wonders whether it should.

In a hand-written retry of a refused fast mode request on the Claude API, deleting `speed` makes the retry run at standard speed. The field should stay only where the studio has fast mode on the fallback model, and then the retry must include any beta that fast mode needs there.

The direction of the change matters if the retry uses a credit token, which stays valid only when certain fields of the retry match the refused request. Deleting `speed` keeps the token valid. Adding `speed` to a retry whose original lacked it does not.